`ANTHROPIC_API_KEY` is the environment variable that switches off automatic use of an `ant` CLI sign-in. After you run `ant auth login`, both the Anthropic SDK and the `ant` command-line tool pick up your sign-in credentials on their own when calling the Claude API. That holds only while `ANTHROPIC_API_KEY` is not set.